The gl-reconciler component, part of the GL Reconciler plugin in the Claude marketplace, reconciles the general ledger to the subledger across asset classes for a trade date. According to the plugin's listing, it finds breaks (items where the two ledgers differ), traces their root cause, and routes the exception report for sign-off. It is meant for daily or month-end reconciliation runs.